**`source` value `url` in `allowedPluginMarketplaces` (Claude Desktop)**

`url` is a value for `allowedPluginMarketplaces[].source` that Claude Desktop added, then in beta, in v1.32352.0 on 2026-08-17. It describes a plugin marketplace that is a hosted `marketplace.json` manifest whose plugins are zip archives. The app fetches it over HTTPS, so no git is needed on the device. An entry with this source sets its `url` field to the manifest address. The fields `repo`, `ref` and `path` do not apply to such an entry.